A request can remain refused on the Claude API even though its refusal category is not among those excluded from server-side fallback, the API's retry on another model. The reason is that the category lacks a recommended model, so default routing has no model to send the request to. Applications should keep their own handling for refusals when they use this setting:

```
fallbacks: "default"
```